**What Claude Code's screen reader mode does with visual decorations**

Screen reader mode in the Claude Code CLI removes visual decorations from the output. Spinners, progress animations and in-place redraws become plain text that reads in order. Decorative characters, such as box-drawing lines, are removed. The mode requires Claude Code version 2.1.181 or later, and `claude --ax-screen-reader` enables it for one session.